**Q: In the `changed-external` output of validate-plugins, an entry that never sets `strict` counts as non-strict, right?**

No, it works the other way around. The `validate-plugins` action in anthropics/claude-plugins-community, a CI check for Claude plugin marketplace repositories, emits `changed-external` as a JSON array of `{name, source, strict}` objects. In those objects, `strict` is `false` only when it has been set explicitly. An absent or null value is treated as strict. The distinction matters in step 30, the external plugin check: for a `strict:false` (skills-only) entry with no `plugin.json`, the action synthesizes a minimal manifest and validates that instead of failing for a missing manifest.